A workshop facilitator has hired a developer to build a Windows app where groups sketch on a shared board, mark up presented screens, split into small rooms, and save the board afterward. The developer needs the events behind each feature.

All of them belong to `IZoomVideoSDKDelegate`, the event interface of the Zoom Video SDK, as listed for Windows in the Zoom plugin for Claude (anthropics/knowledge-work-plugins). The whiteboard has `onUserWhiteboardShareStatusChanged` and an export callback, shown below, that fires when an export completes. Annotation has four: `onAnnotationHelperCleanUp`, `onAnnotationPrivilegeChange`, `onAnnotationHelperActived` (spelled that way) and `onAnnotationToolTypeChanged`. Small rooms are subsessions, the SDK's breakout rooms, and their callbacks include `onSubSessionStatusChanged` and `onSubSessionManagerHandle`.

```cpp
void onWhiteboardExported(ZoomVideoSDKExportFormat format,
                          unsigned char* data, long length) override {
    // Called when whiteboard export completes
}
```

The saved board comes from `data` and `length`, in the given `format`.